When Claude Desktop on third-party (3P) uses the Claude API without a static key and without a credential helper, users sign in and approve on Claude Console pages that open in their default browser. Those pages require `challenges.cloudflare.com`, `hcaptcha.com`, `*.hcaptcha.com`, and `platform.claude.com` on the firewall allowlist. Add `sso.claude.com`, `api.workos.com`, and `auth.workos.com` if single sign-on is used for Claude Console. The option is named **Sign in with Claude Console**, and the app's **Egress** allowlist can omit its hosts.